Two teammates at a concert-ticketing company belong to the same claude.ai group, which carries the same custom role. One of them opens the security review screen without trouble. The other, who is listed as an **Admin**, cannot see it, even though Admin sounds like the more powerful label.

The Members page explains the gap. A custom role gives access to the Security posture page only to a member whose role type there is **Custom**. For a member with another role type, such as **User** or **Admin**, custom roles give no access to the page, whatever the role's **Security posture** row is set to.

So for the custom role's **Can view** or **Can manage** setting to reach the second teammate, that person's role type on the Members page needs to be **Custom**. Security posture must also be available to the organization.